# How to publish a Client ID Metadata Document for an MCP client

SEP-991, a Model Context Protocol (MCP) proposal created 2025-07-07, lets an OAuth client use an HTTPS URL as its `client_id`. The URL points to a JSON file describing the client, called a Client ID Metadata Document. The proposal is Final and kept as a historical record, so the current MCP specification governs where the two differ.

**1. Choose the URL.** The document MUST be hosted at an HTTPS URL that follows the RFC requirements. The `client_id` URL MUST use the "https" scheme and MUST contain a path component.

**2. Write the document.** It MUST be valid JSON with at least four fields:

- `client_id`, matching the document's URL exactly
- `client_name`, a human-readable name for authorization prompts
- `redirect_uris`, an array of allowed redirect URIs
- `token_endpoint_auth_method`, set to "none" for public clients

The proposal's example contains those four and several more:

```json
{
  "client_id": "https://app.example.com/oauth/client-metadata.json",
  "client_name": "Example MCP Client",
  "client_uri": "https://app.example.com",
  "logo_uri": "https://app.example.com/logo.png",
  "redirect_uris": [
    "http://127.0.0.1:3000/callback",
    "http://localhost:3000/callback"
  ],
  "grant_types": ["authorization_code"],
  "response_types": ["code"],
  "token_endpoint_auth_method": "none"
}
```

Here `client_uri`, `logo_uri`, `grant_types` and `response_types` go beyond the required minimum. The `client_id` is an https URL, while both redirect URIs are http addresses on the local machine.

**3. Check the server before relying on it.** A server that accepts these documents says so in its OAuth metadata with `client_id_metadata_document_supported: true`. When support is unavailable, the client can fall back to Dynamic Client Registration (DCR), which sends metadata to the authorization server's register endpoint, or to pre-registration, where a developer or user registers the client manually.